A ski-resort booking company runs two deployments of the same Claude Fable 5.1 coding agent. One sends beta headers, and the other doesn't. Both need the reminder that gets the model to request independent tool calls together: "First privately list what you need next; then request every item that doesn't depend on another's result in this one response." The code stores it as `BATCH_NUDGE`.

The deployment with the `mid-conversation-system-clear-at-2026-08-21` beta sends it as a turn-scoped system message, a system entry that the Claude API clears once a later user message exists. It goes directly after the tool-results message (Python):

```python
messages.append({"role": "user", "content": tool_results})
messages.append(
    {"role": "system", "content": BATCH_NUDGE, "clear_at": "next_user_message"}
)
```

The deployment without the beta keeps everything in one user message: the `tool_result` blocks come first, followed by a text block holding the sentence.